In Claude Managed Agents (beta), customer-managed encryption keys (CMEK) on Claude Platform encrypt agent configurations, environments, webhooks, sessions, and the events of those sessions. Vault credential values are an exception. Those values, which include OAuth tokens and client secrets, are encrypted with Anthropic's key and not with the customer's.